**I'm defining a database table for marketplace validation results. Do the repo check and the zip check need separate schemas?**

One schema covers both. In the Claude Enterprise Plugins API, `validate_repository` and `validate_archive` return the same object, with `type: "plugin_marketplace_validation_report"` and these fields:

- `valid`
- `ref`
- `commit_sha`
- `total_plugin_count`
- `manifest_error`
- `manifest_error_code`
- `plugin_errors`
- `plugin_warnings`

Make the two manifest columns nullable. `manifest_error` and `manifest_error_code` are set when nothing could be validated: the source could not be read, or `marketplace.json` is missing, malformed, or over a limit. Findings about individual plugins go in the `plugin_errors` and `plugin_warnings` lists instead. `ref` can also be `null`, for example when you validate an archive.